**Claude's thinking block came back with `"thinking": ""`. Can I skip it when I reply with the tool output?**

Send it anyway, `signature` included. An empty `thinking` string doesn't change the Claude API's pattern of three messages: the original user message, the assistant message exactly as received, and a new user message with the `tool_result`.

```json
{
  "messages": [
    { "role": "user", "content": "What's the weather in Paris?" },
    {
      "role": "assistant",
      "content": [
        { "type": "thinking", "thinking": "", "signature": "EqMBCkYICxIM..." },
        {
          "type": "tool_use",
          "id": "toolu_01CswdEQBMshySk6Y9DFKrfq",
          "name": "get_weather",
          "input": { "location": "Paris" }
        }
      ]
    },
    {
      "role": "user",
      "content": [
        {
          "type": "tool_result",
          "tool_use_id": "toolu_01CswdEQBMshySk6Y9DFKrfq",
          "content": "20°C, sunny"
        }
      ]
    }
  ]
}
```

The `tool_use_id` in the last message repeats the `id` of the `tool_use` block, and the signature shown here is shortened.